**Q: I've built inbox searches for years, and wide keyword lists always drag in junk. Am I right that the review-reputation skill accepts that noise on purpose when it searches Gmail for customer complaints?**

Yes, that is a deliberate trade-off. The review-reputation skill in Anthropic's Small Business plugin favors a broad Gmail keyword list and leaves the filtering to theme extraction, the step where Claude groups customer signals under themes such as "Slow shipping." The skill's gotchas file states it this way: "Let theme extraction filter signal from noise — over-inclusion is cheaper than a missed theme." Irrelevant emails caught by a wide search can be filtered out at that stage. A tight list risks missing a whole theme, since customers often write things like "took forever" instead of standard complaint keywords.